A marketing analyst keeps switching to Box to find a brief, download it, and attach it to a chat. His administrator can shorten that in Claude Desktop on 3P 20.12914.0 or later by setting `mcpFileMentionsEnabled` to `true`. Users then type @ in a chat or a task and pick a file from their own Google Drive or Box.

The key is off by default. In the Enterprise Admin Console it appears as **Let members add files with @**, and it has no effect in a HIPAA-ready organization. Each service needs an entry in `managedMcpServers`, the list of deployed MCP servers: Box's own server, or Google's Drive server, which can also sit behind the organization's gateway.

Users should know that whatever they type after @ goes to Google Drive or Box before they send the message.